A contract-lifecycle vendor prototyped lease summaries with Claude in a Python notebook, but its production backend is Java and a partner integration is written in Go. The team needs a way to pull text out of PDFs in each language.

Anthropic's legal summarization examples extract PDF text before calling the Claude API, with a different library per language:

| Language | Library |
| --- | --- |
| Python | `pypdf` |
| TypeScript | `pdf-parse` |
| C# | `PdfPig` |
| Go | `github.com/ledongthuc/pdf` |
| Java | `org.apache.pdfbox:pdfbox` |
| PHP | `smalot/pdfparser` |
| Ruby | `pdf-reader` |
| Rust | `pdf-extract` |

Following those examples, the vendor's Java backend would use `org.apache.pdfbox:pdfbox` and the Go integration `github.com/ledongthuc/pdf`. The library's job is to read the PDF's contents and convert them to text. The next step is cleanup, which removes page numbers and extra whitespace before the text is summarized.